"How do I color only the top row and leave the others different?" asks a swimming coach who generates a PDF of race times with the Python library reportlab. A reportlab table is styled with `table.setStyle(TableStyle([...]))`, and each entry in the list is a tuple of a command, a start cell, an end cell and values. The two cells mark the range that the command affects.

The example in the pdf skill's reference (REFERENCE.md) in Anthropic's anthropics/skills repository, which uses sample sales data, relies on three ranges. The range `(0, 0), (-1, 0)` styles the header row, `(0, 1), (-1, -1)` styles the body rows, and `(0, 0), (-1, -1)` styles the whole table.

```python
table = Table(data)
table.setStyle(TableStyle([
    ('BACKGROUND', (0, 0), (-1, 0), colors.grey),
    ('BACKGROUND', (0, 1), (-1, -1), colors.beige),
    ('ALIGN', (0, 0), (-1, -1), 'CENTER')
]))
```

The coach needs the first range for the top row.